**We haven't hooked up any of our systems yet, and honestly it could be a while. What can I do with Anthropic's sales plugin in the meantime?**

You can use all of its skills. Every skill in the sales plugin, which lives in Anthropic's knowledge-work-plugins repository, also works with no connectors at all. A connector is the link between Claude and an outside tool such as a CRM or calendar. Without one, you supply the material yourself: upload an export or paste in your notes, and the skill works from that. The plugin's README gives a pipeline export, a transcript and a list of accounts as examples of files you might upload.